The 1.x line of the Anthropic Python SDK has a new minimum Python version, meaning the oldest Python release on which the package is supported differs from that of the 0.x line. The exact version is stated in the upgrade guide at `https://github.com/anthropics/anthropic-sdk-python/blob/main/MIGRATION.md`. A team upgrading a Claude API project from 0.x can compare that number with the Python interpreter that the project runs on.